**Our client's event stream gets closed after about ten quiet minutes on self-hosted Claude Managed Agents. Can I set something to 0 so that it never closes?**

The ten minutes match the default of `limits.event_stream_idle_timeout` (`CMA_LIMITS__EVENT_STREAM_IDLE_TIMEOUT`), which is `10m`. It is the length of time a client's event stream may go with no event before the server closes the stream.

Zero isn't accepted, because the value has to be greater than zero. You can choose a longer duration if your sessions have long gaps between events. Take care not to edit the similarly named `limits.stream_idle_timeout`, which concerns a model call's response delivering nothing and not a client's event stream.